**We have services in several languages. Is "fetch all vaults" written the same way in each Anthropic SDK?**

Not quite. Every SDK has an auto-paginating iterator for Claude Managed Agents (beta) lists, but you reach it differently. In Python and TypeScript, iterating the list result directly walks through all pages:

```python
for vault in client.beta.vaults.list():
    print(vault)
```

The other SDKs expose the iterator through a separate method. Looping over their plain list result, such as what `client.Beta.Vaults.List` returns in Go, gives you one page only, so a service written that way undercounts once the list spans multiple pages.

One behavior is shared across languages: the iterator follows the `next_page` cursor and moves forward only.